**Q: Where do a tool's arguments go, and how do I mark one as mandatory?**

They go in `input_schema`, the part of a Claude Messages API tool definition that lists the tool's parameters in JSON Schema. Each parameter has a name, a type and its own description. The `required` list names the parameters that must be given.

```json
"input_schema": {
  "type": "object",
  "properties": {
    "project_id": {
      "type": "string",
      "description": "Full Meridian job number in the format MEG-YYYY-NNNN, e.g. MEG-2026-0142."
    }
  },
  "required": ["project_id"]
}
```

Here the parameter's name is `project_id`, its type is `string`, and its description spells out the job number format used by Meridian, a fictional consultancy. Because `project_id` appears in `required`, it must be supplied. A parameter left out of that list can be omitted.